Yuki, a product manager, is drafting a spec for an onboarding flow built on the Claude API. She wants to describe the step in which one of her company's customers signs up for a program, and she needs the API's exact name for that step so that the engineers and the spec use the same words.

The Claude API's beta user profiles call it `BetaUserProfileEnrollEndUserAction`. This object means that the end-user whom the user profile represents enrolls in a program. Its identifying field has a fixed value:

```
type: "enroll_end_user"
```

The object is the variant listed under `BetaUserProfileAction`, which is the action taken by the person who opens an action URL. Since actions are discriminated by `type`, the string `"enroll_end_user"` is what marks an action as an enrollment. In her spec, Yuki writes that the person enrolling is the end-user whom the profile represents, and she notes that the feature is in beta.